A friendly name like "Claude Opus 5.5" is a label for people to read, and it is not the model ID. The Claude API expects the alias, which is lowercase and hyphenated: `claude-opus-5-5`. The Python SDK call to the Models API takes that alias:

```python
m = client.models.retrieve("claude-opus-5-5")
m.id             # model ID
m.display_name   # friendly name
```

Use only IDs that are listed exactly. An ID that was guessed or constructed and is incorrect causes an API error.